"Claude in Microsoft Foundry: Tool Integrations in Practice" is a webinar that covers five tool integrations available for Claude in Microsoft Foundry hosted on Azure: tool search, the MCP connector, web search, web fetch, and structured outputs. It explains how each of them works in that environment and how to confirm that a setup is correct. The session also goes through the setup checks that get all five tools running correctly the first time.